Three weeks after onboarding, patent attorney Olu finally gets access to a research service and wants his assistant to notice it without repeating the whole setup conversation. With the ip-legal plugin from Anthropic's claude-for-legal repository, he re-runs the onboarding skill with a flag that re-probes integrations only:

```
/ip-legal:cold-start-interview --check-integrations
```

This repeats the availability check for IP management, patent research, legal research, document storage and Slack, so his new Solve Intelligence connector gets checked. The weeks without it did not block him. The cold-start-interview skill says that features needing a connector work when it is there, and that features lacking one "fall back to manual gracefully instead of failing silently."